**Q: We're staying on Claude Opus 5.5 instead of upgrading, because I heard only the newest models dropped forced tool calls. Correct?**

Holding back won't help there, because Claude Opus 5.5 rejects forced tool use as well. A forced call means a `tool_choice` of type `any` or `tool` in the Messages API, and eight models return a 400 error for both types:

- Claude Opus 5.6 and Claude Opus 5.5
- Claude Sonnet 5.6 and Claude Sonnet 5.5
- Claude Fable 5.2 and Claude Fable 5.1
- Claude Mythos 5.2 and Claude Mythos 5.1

With any of these, leave `tool_choice` at `auto` and say in the prompt when the tool should be used. Claude Haiku 5.5 is an example of a model that does accept forced calls.